**Async service on `anthropic[aiohttp]`, moving to 1.x. Keep `httpx-aiohttp` pinned or drop it?**

Drop it, on one condition: the pin exists only so that `DefaultAioHttpClient()` works. In the `anthropic` Python SDK 1.x the aiohttp transport behind that client ships inside the SDK, and the `aiohttp` extra installs just `aiohttp`. The extra keeps its name, so a requirements file that held both entries can shrink to one line:

```
anthropic[aiohttp]>=1,<2
```

Before deleting the pin, search the project for `httpx_aiohttp` and `httpx-aiohttp`. If your own code uses that package for some purpose other than `DefaultAioHttpClient()`, the condition isn't met. Regenerate the lockfile afterwards if the project has one.